**Briefing: irregular identifiers in the Zoom Video SDK for Windows**

Most names in the Zoom Video SDK's Windows C++ API follow visible patterns, such as a `ZoomVideoSDK` prefix on structs and a lowercase `get` on accessors. The API reference in the Zoom plugin for Claude (repository `anthropics/knowledge-work-plugins`) records several names that break those patterns, and they are given here exactly as it spells them.

**A struct spelled "Steaming".** The streaming join context appears as `ZoomVideoSDKSteamingJoinContext`, with no "r" after the "t".

**Two structs with a `tag` prefix.** Video preference settings use `tagVideoPreferenceSetting`, and proxy configuration uses `tagProxySettings`. The first name is singular and the second is plural.

**One capitalized accessor.** The main interface, `IZoomVideoSDK`, declares five settings accessors. Four start in lowercase: `getAudioSettingHelper()`, `getVideoSettingHelper()`, `getShareSettingHelper()` and `getNetworkConnectionHelper()`. The exception is `GetAudioDeviceTestHelper()`, written with a capital G, which returns `IZoomVideoSDKTestAudioDeviceHelper*`.

**Factory functions outside the interface.** Creation and destruction of the SDK object are handled by standalone functions whose names are capitalized and end in `Obj`:

```cpp
// Create SDK object
IZoomVideoSDK* CreateZoomVideoSDKObj();

// Destroy SDK object
void DestroyZoomVideoSDKObj();
```

Neither function has parameters. The first yields the `IZoomVideoSDK*` through which the settings accessors are called:

```cpp
IZoomVideoSDK* sdk = CreateZoomVideoSDKObj();
// after sdk->initialize(...)
IZoomVideoSDKTestAudioDeviceHelper* tester = sdk->GetAudioDeviceTestHelper();
```